**Q: Where's the knob for how hard Claude Opus 5.6 thinks? And what do I get if I set nothing at all?**

The control is `output_config.effort`, and its default is `medium`. On Claude Opus 5.6, Claude Opus 5.5 and Claude Sonnet 5.6, leave `thinking` out of the request and set the effort level to choose thinking depth:

```json
{
  "model": "claude-opus-5-6",
  "max_tokens": 4096,
  "output_config": {"effort": "high"},
  "messages": [{"role": "user", "content": "Review this migration plan."}]
}
```

The older controls do not work on these three models. Sending `thinking: {type: "disabled"}` or `budget_tokens` makes the Claude API return a 400 with the message `"thinking.type.disabled" is not supported for this model`.